After every race, a running club exports finish times to a spreadsheet file. Its Ruby app currently chops the file into chunks and sends them as chat messages to the agent that drafts the results newsletter.

Claude Managed Agents can hand the agent the file itself, in two steps. First the app uploads it with `client.beta.files.upload`, passing a `Pathname`. Then it creates the session (one run of the agent) with a `file` entry in `resources:` that refers to the upload's ID.

```ruby
require "pathname"

file = client.beta.files.upload(file: Pathname("data.csv"))

session = client.beta.sessions.create(
  agent: agent.id,
  environment_id: environment.id,
  async_tools: {type: "enabled"},
  resources: [
    {type: "file", file_id: file.id, mount_path: "/data.csv"}
  ]
)
```

`mount_path` determines where the file is mounted, so the app's first message can point the agent to `/data.csv`. The `agent` and `environment` in this code already exist from setup.